Trusting an in-house certificate authority on a Docker Compose deployment of self-hosted Claude Managed Agents starts with a look at `.env`. When `SSL_CERT_FILE` is already there, put the certificate into the file it names. When it isn't, place the certificate next to `docker-compose.yml` under the name `ca.pem`, make it readable with `chmod go+r ca.pem`, uncomment the `/etc/cma-server/ca.pem` mount, and add `SSL_CERT_FILE=/etc/cma-server/ca.pem` to `.env`. A `cma-server` service with a separate `volumes:` list needs the mount there as well. Finish with a restart. Upgrades require copying `ca.pem` and repeating the Compose file edits before the new stack starts.